**Q: My company runs everything through Azure. Is there a TypeScript library that lets me call Claude through Microsoft's Foundry service?**

Yes. The Anthropic SDK for Microsoft Foundry is a TypeScript library that gives convenient access to the Claude API via Microsoft Azure AI Foundry. It is published on npm under the name `@anthropic-ai/foundry-sdk`. You create an `AnthropicFoundry` client, give it the name of your Foundry resource and a credential, and then send requests with `client.messages.create`:

```ts
import { AnthropicFoundry } from '@anthropic-ai/foundry-sdk';

const client = new AnthropicFoundry({
  apiKey: process.env.ANTHROPIC_FOUNDRY_API_KEY,
  resource: 'example-resource',
});
```

If you were calling the Claude API directly at api.anthropic.com instead, you would use `@anthropic-ai/sdk`.